**Where each step happens: Claude and Glovo compared**

The Glovo plugin, listed in the Claude marketplace on claude.com with an "Add to Claude" button, divides a shopping task between two places. Its listing promises help with finding anything a user needs in their city and having it delivered in minutes, wherever the user is; the tagline is "Anything delivered in minutes." The table sorts the steps by location, as the listing describes them.

| Step | Where it happens |
|---|---|
| Finding items in the user's city | In Claude |
| Refining results by budget, brand, features, ratings and preferred stores | In Claude |
| Viewing live availability, prices and store details | In Claude |
| Completing the purchase | In the Glovo app or on the Glovo website |

**The Claude side.** Discovery and comparison belong here. A user can tighten a set of results with any of the five refinement criteria and consult prices, store details and live availability before deciding. Glovo's marketplace entry lists two tools, `search_products` and `render_products_carousel`.

**The Glovo side.** Checkout belongs here. According to the listing, when the user is ready to order, Claude takes them directly to Glovo, and the purchase is completed there. Two destinations are named for this handoff, the app and the website.

A person who adds Glovo to Claude should therefore expect to choose an item in Claude and then finish the order with Glovo itself.